Before an MCP server's tools can reach Claude through the Go SDK's beta tool runner, the program needs an open session with that server. It identifies itself by name and version, then connects using the command for the server, `mcp-server` in this example. The calls come from `github.com/modelcontextprotocol/go-sdk/mcp`, imported as `mcpsdk`: `NewClient` builds the client and `Connect` opens the session.

```go
mcpClient := mcpsdk.NewClient(&mcpsdk.Implementation{Name: "my-app", Version: "1.0.0"}, nil)
session, err := mcpClient.Connect(ctx, &mcpsdk.CommandTransport{Command: exec.Command("mcp-server")}, nil)
if err != nil { log.Fatal(err) }
```